**I have a function that returns an Entra token. Where does it plug into `anthropic.Anthropic()`?**

*AKS pod, Entra Workload Identity, Anthropic Python SDK.*

Pass the function itself, uncalled, to `WorkloadIdentityCredentials`, and give that object to the client as `credentials`. Below, `fetch_entra_token_via_federation` stands for your function, which takes no arguments and returns the Entra access token string.

```python
import os

import anthropic
from anthropic import WorkloadIdentityCredentials

client = anthropic.Anthropic(
    credentials=WorkloadIdentityCredentials(
        identity_token_provider=fetch_entra_token_via_federation,
        federation_rule_id=os.environ["ANTHROPIC_FEDERATION_RULE_ID"],
        organization_id=os.environ["ANTHROPIC_ORGANIZATION_ID"],
        service_account_id=os.environ["ANTHROPIC_SERVICE_ACCOUNT_ID"],
        workspace_id=os.environ.get("ANTHROPIC_WORKSPACE_ID"),
    ),
)

message = client.messages.create(
    model="claude-opus-5-6",
    max_tokens=1024,
    messages=[{"role": "user", "content": "Hello from Azure"}],
)
```

The other arguments identify your federation rule, organization, service account, and workspace. Calls such as `client.messages.create(...)` work as usual, while the SDK exchanges the Entra token for an Anthropic access token and calls your function again at each refresh.